# How a Tool Call Ends: The `status` Field in the Claude API

Every call to a tool that your application runs receives a `tool_result` block. With async tools, available on models that support them, that block also tells the Claude API whether the call has finished. The `status` field carries this information.

A value of `running` keeps the call open, and the call accepts further results, which are called late results. A value of `completed` ends the call, and it is equivalent to sending a block that has neither `status` nor `is_error`. A value of `failed` ends the call with an error, and it is equivalent to `is_error: true`.

The two fields are alternatives. One block may carry `status` or `is_error` but never both, no matter which values they hold, so pairing `"status": "completed"` with `"is_error": false` is also disallowed. A `failed` result has the same content rule as `is_error: true`: the `content` must be text and must not be empty.

```json
{
  "type": "tool_result",
  "tool_use_id": "toolu_07",
  "content": "The package name was not found.",
  "status": "failed"
}
```

The wording of `content` has no effect on a call's state. A first result that reads "still working" but omits `status` is a final result, and the call accepts no late results.

The two ending values aren't reserved for slow tools. Any tool that the application runs can return `completed` or `failed` on its first result. Such a call doesn't need the wait tool (`wait_20261101`), the tool that lets Claude wait for a result. A request needs that entry when its `messages` contain a running result or a late result.